**Which environment type gives an agent memory on AWS or Google Cloud?**

Suppose a Claude Managed Agents (beta) session needs a memory store and you are on Claude Platform on AWS or on Claude Models on Google Cloud (Anthropic managed). Hosting the sandbox yourself rules it out: AWS refuses the attachment when the session is created, and the Google Cloud offering does not support stores on self-hosted sessions. The environment type that accepts them normally on either platform is `cloud`, where Anthropic runs the container.